Unless its definition says otherwise, an MCP tool is described as one that may interact with an "open world" of external entities. A server whose tool works within a closed domain has to override that default of `true`. Under Model Context Protocol specification 2026-07-28, it does so by setting `openWorldHint` to `false` in the tool's `annotations` field, of type `ToolAnnotations`. Clients should treat the value as a hint with no guarantee attached.

```json
"annotations": {
  "openWorldHint": false
}
```